A QA engineer has captured a header from a test run and needs to find the matching trace in the team's backend:

```
traceparent: 00-1d5dcf464f37ba0cf3357bef68d5319e-a33e2f3d458804bc-03
```

This is the `traceparent` header that the `anthropic` SDK sends as part of its OpenTelemetry tracing (beta). Its format is `00-<trace id>-<span id>-<flags>`. Here `1d5dcf464f37ba0cf3357bef68d5319e` is the trace ID, shared by every span in the tree, and that is the value to search for. `a33e2f3d458804bc` is the ID of the SDK's own span for the request. The Claude API reads the header and parents its SERVER span under that span. In the flags, bit 0 is the sampled flag and bit 1 marks the trace ID as random, so `03` means both are set.